Base prices double at each step from Claude Sonnet 5.6 upward: $2 input and $10 output per million tokens there, then $4 and $20 on Claude Opus 5.6, then $8 and $40 at the top. Claude Haiku 5.5 sits below them all, starting from $0.10 and $0.50. Paying more buys no larger limits, because all four models have 1M tokens of context and 128K tokens of synchronous Messages API output. The model at the top is Claude Fable 5.2.